**Q: Given how regulated insurance is, I assume DXC sends everything in Assure to the most capable model available. Correct?**

No. DXC Technology routes work in Assure, its Claude-powered orchestration platform for insurance, across model tiers, because not every decision needs the same model. According to Anthropic's case study on DXC, simple triage runs on lighter tiers, while a hundred-page claim gets routed to a frontier model. Frontier models are reserved for those hundred-page claims files. Long files were one of the points DXC examined when choosing a model: commercial claims files can run hundreds of pages, and DXC reported that Claude held context on them in its testing.